**Q: Odd situation. Our Claude API requests read almost all their input from the cache, and the organization's limit has plenty of headroom, but one workspace is getting requests rejected. I suspect the `input_tokens_per_minute` limit we put on that workspace. Could that be it?**

It could. Cache reads count toward a workspace's `input_tokens_per_minute` limit, so that limit can reject requests that read mostly from the cache while the organization's limit still has room.

Two rules of the Claude API's beta workspace rate limits produce this result. The workspace limit applies alongside the organization's limit, not in place of it. And on current models the organization's input-token limit usually has the type `input_tokens_per_minute_cache_aware`, which does not count cache reads.